**The two "updated" events for a Bundle credential**

`ccr_agent_proxy_credential_updated` is recorded in the Activity Feed when a Claude Tag Bundle credential's name, hosts or `auth` change. `ccr_agent_proxy_rule_updated` is recorded when a credential's hosts or paths change, or when a domain entry changes. Hosts are on both lists, so a host change records both events. Adding a credential and deleting one likewise record a credential event together with a rule event. The Claude Tag API is in beta for Claude Enterprise organizations only.